**Q: Logs from my Claude Messages API agent show one turn with an `advisor` call and a call to my `run_bash` function, but no advice anywhere. Did the advisor request get dropped?**

It is still pending. The advisor tool (beta, type `advisor_20260301`) lets the executor, the model doing your task, consult a higher-intelligence advisor model. When the executor also calls one of your client tools in the same turn, the response ends with `stop_reason: "tool_use"`, because your result is needed first. You won't see `"pause_turn"` in that situation.

Run the bash command, put its output in a `tool_result` block, and send the next request. The waiting advisor call runs at the start of that request.